To measure attendance and gather session analytics, an Android app built on the Zoom Meeting SDK can track lifecycle events while running its sessions through breakout room and in-meeting chat flows. The Zoom plugin for Claude, found in the anthropics/knowledge-work-plugins GitHub repository, describes this combination as its training/coaching session app scenario within the Android Meeting SDK skill.